# Forum answer: "My Sonnet code runs on Foundry. What changes for 5.6, and for Bedrock later?"

> We call an older Sonnet model through Microsoft Foundry and set `budget_tokens` to control thinking. We want Claude Sonnet 5.6 now and may add Amazon Bedrock next quarter. Where do we start, and will the model be around long enough?

**Start with a read-only report.** Before touching files, ask Claude to inventory the damage:

```text
/claude-api list what breaks moving to claude-sonnet-5-6. Don’t edit code.
```

After you have read the list, hand over the edits:

```text
/claude-api migrate this project to claude-sonnet-5-6
```

Two sibling prompts cover other jobs. `/claude-api update this project’s prompts for claude-sonnet-5-6. Only fix behavior that I confirm.` revises prompts, and `/claude-api build a small app that uses claude-sonnet-5-6` begins from nothing.

**Rethink your thinking setting.** A manual `budget_tokens` value is extended thinking, the mode of earlier models. Claude Sonnet 5.6 uses adaptive thinking, in which the model decides how much to think, and it is always on. You steer the depth with the effort parameter, whose default on the Claude API is `medium`.

**Keep the ID configurable.** On Microsoft Foundry the ID is `claude-sonnet-5-6`. That same string works on the Claude API, on Claude Platform on AWS, and on Claude Models on Google Cloud, whether Google managed or Anthropic managed. Amazon Bedrock (bedrock-runtime) is the one exception among the six platforms: it takes `global.anthropic.claude-sonnet-5-6`. Be careful with the two Amazon-related options, because Claude Platform on AWS uses the short ID and Bedrock uses the prefixed one.

**On lifespan.** Claude Sonnet 5.6 was released on December 21, 2026, and its status is Active (latest). Retirement comes no sooner than December 21, 2027. Read that date as the earliest possible retirement, since no exact day is fixed by it.